Little data, few consumers of the output, or a data model likely to stay simple can each make some analytics-agent processes overkill. Audience matters as well: where users are data scientists able to spot a wrong answer, more errors may be tolerable than where users have no familiarity with the underlying data model. Anthropic's data team makes both points about its own practices in "How Anthropic enables self-service data analytics with Claude," published in June 2026.